**A conversation about Claude's moderation JSON (Python SDK)**

Two developers were reading Anthropic's content moderation examples for the Claude API.

"Where does the JSON come from?" the newer one asked.

Her colleague said the prompt requests it. In `moderate_message_with_definitions`, the prompt says "It's important that you remember all unsafe categories and their definitions" and then demands ONLY a JSON object, with no markdown formatting or code fences. The fields are `violation` (a Boolean), `categories` (those violated) and `explanation` (optional, for violations only). He showed the call, where `client` is the SDK client and `assessment_prompt` holds that prompt:

```python
response = client.messages.create(
    model="claude-haiku-4-5-20251001",  # Haiku model for lower costs
    max_tokens=200,
    messages=[{"role": "user", "content": assessment_prompt}],
)
text_block = next(block for block in response.content if block.type == "text")
assessment = json.loads(text_block.text)

contains_violation = assessment["violation"]
violated_categories = assessment.get("categories", []) if contains_violation else []
explanation = assessment.get("explanation") if contains_violation else None
```

"So an acceptable comment yields what?"

"`False`, an empty list and `None`. The last two fields are read only when `violation` is true."

She asked whether the graded version looked the same. He said `assess_risk_level` also puts the message and the unsafe categories in its prompt, adds instructions for evaluating risk on a 0 to 3 scale, and asks for JSON with the risk level, the violated categories and an optional explanation:

```python
risk_level = assessment["risk_level"]
violated_categories = assessment["categories"]
explanation = assessment.get("explanation")
```